**Losing either the thinking or the credit**

A Claude Opus 5 request is sent with no `thinking` field, gets refused, and is retried by your code on `claude-opus-4-8` with a credit token. Left as it is, the retry runs on Claude Opus 4.8 without thinking. If the field is inserted only at this point, the token's match fails. The way to have both in the Claude API is `thinking: {"type": "adaptive"}` on the first request and on the retry.